**The metric of breakdown-diagnosis**

The `breakdown-diagnosis` skill in Anthropic's Claude for Manufacturing plugin names one metric for itself: mean time to repair, abbreviated MTTR. The skill ranks likely causes when a machine goes down, and it opens with the claim that the largest component of MTTR is usually not the repair itself but working out what is wrong.